Turning on automatic pause is reserved for administrators in self-hosted Claude Managed Agents. With it on, risk detection, the feature that flags risky sessions, can pause an agent. Manual control is wider, because anyone who can update an agent can pause and resume it. One exception limits resuming: if risk detection paused the agent, or an administrator did, only an administrator can resume it.